A technical writer has reworded the instructions for her slide-making agent and saved the file. She now wants the deployed agent to pick up the change and her file to stay in step with it.

The Eval-Driven Agent Development workshop, found in the GitHub repository anthropics/cwc-workshops, does this in two steps, which its CLAUDE.md tells Claude to follow when asked to update a resource. First, the YAML file is piped into the `update` command of the `ant` CLI:

```
ant beta:agents update < ./resources/agent.yaml
```

Second, the `version` key in that file is bumped to the new version given in the response, for example from 1 to 2:

```diff
  id: agent_abc123...
- version: 1
+ version: 2
  name: workshop-pptx-01-polish
```

The `id` line stays as it was. The new number should be read from the response.